Two companies call the Claude API. At the first, only the company itself uses Claude. At the second, customers use Claude by way of the company's product, so their requests arrive mixed in with the company's own. The second company has end customers, the term for customers who use Claude through an organization's product or platform, and it is the kind of organization that user profiles were built for. The first company has no such customers and doesn't need user profiles.